**Q: We're a small shop with no device management at all. Can Claude Desktop still get its config from our bootstrap endpoint, and will it stay locked to it?**

It can get the config, but this route won't lock it. Without MDM, you give each user a small JSON file holding the bootstrap keys, which point the app at the HTTPS server that returns their configuration: `bootstrapUrl`, plus `bootstrapOidc` if you use a separate identity provider. The user loads the file in Claude Desktop from **Developer → Configure Third-Party Inference… → Import configuration**.

Imported keys remain under the user's control. They can edit or remove them, so importing alone doesn't keep a device on your server's configuration.